**Surely Claude Haiku 5.5 has a smaller built-in tool prompt than Claude Opus 5?**

No, the two are identical in token count. On the Claude API, passing `tools` causes a special system prompt that enables tool use to be included automatically. For both Claude Opus 5 and Claude Haiku 5.5, it takes 286 tokens when `tool_choice` is `auto` or `none`, and 406 tokens when `tool_choice` is `any` or `tool`. That is a 120-token difference between the two groups of settings on either model. The counts assume the request has at least one tool, and they are added to your normal input and output tokens.